**I'm new to this and want to show file details in my app. What comes back when I ask the Claude API about a file?**

The Get File Metadata endpoint (`GET /v1/files/{file_id}`, in the Claude API's beta files reference) has this example 200 response:

```json
{
  "id": "file_011CNha8iCJcU1wXNR6q4V8w",
  "created_at": "2025-04-15T18:37:24.100435Z",
  "filename": "document.pdf",
  "mime_type": "application/pdf",
  "size_bytes": 102400,
  "type": "file",
  "downloadable": false,
  "expires_at": "2025-05-15T18:37:24.100435Z",
  "scope": {
    "id": "id",
    "type": "session"
  }
}
```

Nine fields appear at the top level: `id`, `created_at`, `filename`, `mime_type`, `size_bytes`, `type`, `downloadable`, `expires_at` and `scope`. For a details view, `filename` gives the name, `mime_type` the format, and `size_bytes` the size as a number of bytes. The `type` field here is `"file"`, and `downloadable` is a boolean that is `false` for this example PDF.